# `is_error: true` for rejected tool calls in the Rust MCP client

Setting `"is_error": true` on a `tool_result` block marks it as a failed tool call. The Rust client in the Model Context Protocol (MCP) "Build an MCP client" tutorial, docs version 2026-07-28, uses it when the MCP server rejects a call that Claude requested. The query keeps going: the error message travels back to Claude inside the failed result, so Claude can read it and try something else.

```rust
tool_results.push(json!({
    "type": "tool_result",
    "tool_use_id": id,
    "content": format!("Tool call {name} failed: {error}"),
    "is_error": true,
}));
```

Here `id` and `name` come from Claude's `tool_use` block.